Henrik, an IT engineer at a shipbuilder, is setting up two logins for Claude Desktop. One goes through a Microsoft Entra app limited to his company's directory. The other uses a provider that publishes no discovery document, so its endpoints can't be looked up automatically.

Both managed MCP servers need extra fields under **Bring your own client** in the **OAuth** menu. For the single-tenant Entra app, he enters the Directory (tenant) ID in **Tenant ID**, which also requires **Scope**. A GCC High or DoD tenant is the exception: **Tenant ID** stays empty and **Authorization server** holds the tenant's issuer:

```json
["https://login.microsoftonline.us/<tenant-id>/v2.0"]
```

For the provider without a discovery document, he fills in **Authorization URL** and **Token URL**, both HTTPS endpoints and always as a pair. These two fields are hidden when **Tenant ID** or **Authorization server** is set.